Batch requests addressed to Claude Opus 5.6 or Claude Sonnet 5.6 fall outside the beta that allows `max_tokens` up to 300,000 in the Message Batches API, which runs Messages API requests asynchronously. A developer planning a Go SDK batch on either model should not count on that raised cap, since it is offered only on supported models and these two are excluded. The beta in question, enabled through the `Betas` field of `BetaMessageBatchNewParams`, is named `output-300k-2026-03-24`.